# JSON schemas in the Claude Messages API

A JSON schema describes the shape of JSON data. The Claude Messages API accepts one in an output format object and another in each custom tool definition, and the two differ in field names and constraints.

The first is `JSONOutputFormat`, an object with exactly two fields. Its `type` is `"json_schema"`, and its `schema` is a map holding the JSON schema of the format.

```json
{
  "type": "json_schema",
  "schema": {
    "type": "object",
    "properties": {"summary": {"type": "string"}}
  }
}
```

The second is `input_schema` on a custom `Tool`. It defines the `input` that the tool accepts and that the model will produce when it calls the tool. The schema's `type` must be `"object"`. A `properties` map and a `required` array of strings are both optional.

```json
{
  "name": "lookup_city",
  "input_schema": {
    "type": "object",
    "properties": {"city": {"type": "string"}},
    "required": ["city"]
  },
  "strict": true
}
```

This second example leaves out the tool's own `type`, which is permitted because that field is optional and takes `"custom"` or null. The `name` identifies the tool in the model's calls and in `tool_use` blocks. Its pattern, `^[a-zA-Z0-9_-]{1,128}$`, allows letters, digits, underscores and hyphens, from 1 to 128 characters.

Further optional fields sit beside the schema. `strict` is a boolean, and a true value guarantees schema validation on both tool names and inputs. `input_examples` is an array of maps. `cache_control`, of type `CacheControlEphemeral`, creates a cache control breakpoint at that point.